The tunnel stack in the Docker Compose quickstart for Claude Platform MCP tunnels (research preview) consists of two containers: the proxy, named `mcp-proxy` in the compose file, and `cloudflared`. A sample MCP server runs alongside them and is not counted as part of the stack. Once everything is running, Claude can reach that sample server at `https://echo.<your-tunnel-domain>/mcp`.